`deployment_run.failed` is the Claude Managed Agents webhook for a scheduled run that did not create a session. The payload is thin, so the reason has to be read from the deployment run: fetch it and look at `error.type` and `error.message`. Its counterpart, `deployment_run.succeeded`, says that the scheduled run created its session. In that case the fetched deployment run provides a `session_id`, and subscribing to that session's events is how you follow the work. Both events identify the run with `data.deployment_run_id`.